Four messages spread over 21 days can each do a different job: open with a specific trigger, follow up with a customer result, share a heads-up that helps the prospect whether or not they buy, and close out cleanly while leaving the door open. One fictional sequence gives them the subjects "Kellogg Street," "Re: Kellogg Street," "Heads up on the code change" and "Last one from me." Its people and companies are made up. It serves as the worked example in the output template of the outreach-composer skill, in Anthropic's Small Business plugin.